A single Claude API tool can't be both loaded on demand through tool search and marked as a prompt-cache breakpoint. Likewise, a user-defined tool can't use strict tool use while also being open to calls from code in the code execution sandbox. These are the only two exceptions to combining the tool definition properties that a given tool supports. The first conflict is the following pair on one tool:

```json
"defer_loading": true,
"cache_control": { "type": "ephemeral" }
```

The second is `strict: true` alongside a code execution caller in that user-defined tool's `allowed_callers` array.